**Monday mismatch, Tuesday failed calls, Wednesday mismatch**

Consider a control that disagrees with your stored attestation activity on Monday. Tuesday's calls to the Compliance API's Security posture endpoint fail, and on Wednesday the same disagreement appears. You act on Wednesday, because Tuesday neither counted nor restarted anything. That is how the daily check handles a Look into verdict in general. It does not apply when a `completed` attestation newer than your first run sits over a failing check (act at once) or when an activity is missing from your store (use the placeholder rules).